After-tax returns on a private equity deal can change materially depending on tax considerations, such as the choice between an asset deal and a stock deal or the use of a 338(h)(10) election. This caution is one of the notes in returns-analysis, a skill for private equity returns modeling that belongs to the valuation-reviewer agent plugin in Anthropic's GitHub repository anthropics/financial-services.